**SEP-2149: reporting for MCP Interest Groups**

SEP-2149 (Final, created 2025-01-15) sets governance rules for Model Context Protocol (MCP) groups, and it places no formal reporting requirements on Interest Groups, the groups that facilitate discussion and gather requirements. Working Groups, which produce SEPs, implementations and code, differ in that they provide quarterly updates. An Interest Group should still keep two things current: its charter and its member list. Being Final, the SEP is a historical record of the accepted design rather than a log of later changes.